**Which credential belongs in a per-session sandbox?**

An agent in a self-hosted Claude Managed Agents (beta) sandbox can run commands that read the worker's environment variables. A credential that opens all sessions in the environment would be exposed to those commands if a launcher forwarded it. For that reason, a sandbox that serves one session should receive the secret from its claimed work item, a credential issued for that session. It should never receive your API key, nor the environment-wide credential, which is the environment key stored in `ANTHROPIC_ENVIRONMENT_KEY`.